**Interview question with a model answer: approving refunds in a Claude agent**

*Question.* A shop has Claude API agents in Java, Ruby and C#, all built on the SDK tool runner (beta), the helper that calls the API, runs tool functions and feeds results back. A person must now approve each `issue_refund` call. What do you recommend?

*Model answer.* Human-in-the-loop approval is one of three needs, along with custom logging and conditional execution, for which the manual agentic loop is recommended. Had the shop asked only to intercept tool errors or to modify results, the runner would cover it and no rewrite would be due.

If the team stays on the runner, a gate inside the tool's run function works in every SDK. The alternative is a take-over, where code inspects the yielded assistant message and sends that message plus a `tool_result` for every call itself. Its effect differs by language.

Java is the simple case. `runner.setNextParams(...)` stops the function, and it is the only SDK take-over listed without a condition.

Ruby stops the function too, but `max_iterations` ignores those turns, so the code counts them:

```ruby
denied_turns = 0
runner.each_message do |message|
  next if approved?(message)               # application code
  denied_turns += 1
  raise "too many denied turns" if denied_turns > 3
  tool_results = declined_results(message) # one per call
  runner.feed_messages({ role: "assistant", content: message.content },
                       { role: "user", content: tool_results })
end
```

C# offers `runner.PushMessages(...)`, which resembles the working take-over in TypeScript and PHP, but the refund function would still execute. There the check goes inside `Run`, which returns a "user declined" result.